Latency reduction on Claude Platform draws on a short list of techniques: choose a model, choose an effort level, shape prompts, and stream output. Effort is the parameter that steers how deeply an adaptive-thinking model thinks. Claude Haiku 5.5 has the fastest comparative latency in the current lineup, although actual latency depends on prompt length, output length, and thinking effort. Anthropic's Reduce latency guide covers these techniques for getting faster responses.